Kofi is comparing how two prompts perform over long Claude Code sessions, and he needs the conversation never to be condensed during a run. He set `DISABLE_AUTO_COMPACT=1`, but an assistant typed `/compact` out of habit and spoiled a trial.

That happened because `DISABLE_AUTO_COMPACT` only stops automatic and idle compaction, Claude Code's condensing of the conversation, and keeps manual `/compact` available. The stricter variable is `DISABLE_COMPACT`. Setting it to `1` disables all compaction, including the `/compact` command and the summarize options in the rewind menu. On his Windows machine, in CMD:

```batch
set DISABLE_COMPACT=1
claude
```

With this in place, neither Kofi nor his assistant can compact by hand during a trial. For ordinary work where he wants to pick the timing himself, `DISABLE_AUTO_COMPACT` is the better choice, since `/compact` still works there.